In a Go service that sorts tenant maintenance requests with Claude, a home-made function reads an environment variable and hands the credential to the client. The reviewer wonders whether that function is needed.

It can go if the variable is named `ANTHROPIC_API_KEY`. The Anthropic Go SDK looks up that variable by default, so a client built with no arguments already has its key for the Claude API:

```go
client := anthropic.NewClient()
```

When the key comes from somewhere else, it is passed explicitly with an option from `github.com/anthropics/anthropic-sdk-go/v2/option`:

```go
client := anthropic.NewClient(option.WithAPIKey("my-anthropic-api-key"))
```

One more check concerns the type of key. For a personal or service account key that is scoped to the organization, requests have to carry the workspace ID in the `anthropic-workspace-id` request header. The team should confirm which kind of key the service uses before deploying it.